After an afternoon of maintenance on an Ubuntu workstation, a systems administrator was still working as root when she typed `claude-desktop` to try the newly installed app. It quit at once with the message "Running as root without `--no-sandbox` is not supported".

The message from the Claude desktop app on Linux (beta) describes how it was started. She launched it as root, and that is why it exited.

To fix this, she logs in as a regular user and starts the app from that account. She can pick **Claude** in the application launcher or run the same command in a terminal as that user:

```bash
claude-desktop
```

From there she signs in with her Anthropic account.